Handed the job of applying to an Anthropic program, the developer of a cinema chain's internal shift-planning helper expects to answer every question from memory. He can't, because most answers in the Enterprise Frontier Safeguards (EFS, in beta) application sit with five other teams: Legal, Finance, cloud admins, Product and Security. The practical move is to send all five requests early.

His own part is small. If he hasn't yet verified his identity in the Verification Portal, Anthropic's site for applying to programs, he supplies a government ID and a selfie.

From Security he needs a named contact who is reachable 24/7. The chain applies on Claude Platform, where that contact has to be on the company's email domain, so an address at another domain won't do.